**Processing a participant's YUV420 frames on Linux**

To handle another user's video frame by frame with the Zoom Video SDK for Linux, get that user's video pipe and subscribe to it with a resolution and a delegate object. Frames arrive as `YUVRawDataI420*` in `onRawDataFrameReceived(YUVRawDataI420* data)`, while changes between video on and video off arrive in `onRawDataStatusChanged(RawDataStatus status)`. Both are overrides in a class such as `VideoDelegate`, which derives from `IZoomVideoSDKRawDataPipeDelegate`.

```cpp
IZoomVideoSDKRawDataPipe* videoPipe = user->GetVideoPipe();
videoPipe->subscribe(ZoomVideoSDKResolution_720P, new VideoDelegate());

// Unsubscribe
videoPipe->unSubscribe();
```